Platform announcements at a small railway need only light rewording, so the developer of the Java display system tries to stop Claude Sonnet 5.6 from reasoning first. The API answers with a 400. Lowering the effort level changes nothing, and capping the reasoning at a small token count fails the same way.

This is expected on the Claude API. Thinking is always on for Claude Opus 5.6, Claude Sonnet 5.6 and Claude Opus 5.5. On these three models, `ThinkingConfigDisabled` is rejected with a 400 whichever effort level accompanies it, and a thinking budget (`ThinkingConfigEnabled.builder().budgetTokens(N)`) is rejected with a 400 too.

The fix in the Java SDK is to remove the `.thinking(...)` call and control depth with effort, which is set inside `OutputConfig`:

```java
.outputConfig(OutputConfig.builder()
    .effort(OutputConfig.Effort.LOW)
    .build())
```

With no effort set, these three models use `medium`.